**Session creation gives a 400 on my `limited` environment, yet my lead agent has no MCP servers at all. Why?**

Look at the agents it lists. With a `limited` environment, Claude Managed Agents (beta) checks MCP hosts for the agent the session runs and also for every agent in `predefined_agents` under `subagents` or `workflows`. If any of them declares an MCP server whose host is missing from the environment's `allowed_hosts`, creating the session fails with a 400 error. A subagent that declares `https://api.githubcopilot.com/mcp/` is enough to trigger it when that host isn't allowed.

There are two fixes. Add each declared server's host to `allowed_hosts`, or set `allow_mcp_servers` to `true` in the environment's networking, which turns this check off.